Writing her first automated check for Claude Code, a bootcamp student named Leila is unsure how a script should report whether the code passed. The ending of `validate-commit.sh`, the `Stop` hook script in the example `code-quality` plugin of Anthropic's plugin-dev plugin (anthropics/claude-plugins-official), pairs a JSON `systemMessage` with an exit code. `ISSUES` is a counter that the script raises by one for each file whose linter fails.

```bash
if [[ $ISSUES -gt 0 ]]; then
  echo "{\"systemMessage\": \"Found $ISSUES code quality issues. Please fix before completing.\"}"
  exit 1
fi

echo '{"systemMessage": "Code quality checks passed. Ready to commit."}'
exit 0
```

With a counter above 0, the script reports the number, asks for fixes and exits 1. Two failing files would produce "Found 2 code quality issues. Please fix before completing." Otherwise it prints the passing message and exits 0.